# Browser State Changes in the Claude Messages API

When an application runs a browser toolset call for Claude through the Messages API (`POST /v1/messages`), it can describe the browser afterwards with a `browser_state` block placed in the `tool_result` content. A `tool_result` carries at most one such block, and only when it is a non-error result answering a browser toolset member's `tool_use`. The server renders the text the model reads from this block; the raw fields are never shown to the model.

The block has two parts. The `tabs` array is the full inventory of open tabs after the call. The optional `state_changes` array lists side effects of the call, namely tabs that were opened and changes in the state of downloads. It accepts between 1 and 200 entries, so a call with no side effects leaves the field out instead of sending `[]`.

Each entry has one of four types:

| `type` | Reports |
|---|---|
| `tab_opened` | A tab the call opened that is still open when the call ends |
| `download_started` | A file download that began during the call |
| `download_completed` | A file download that finished during the call |
| `download_failed` | A file download that failed or was cancelled during the call |

A `tab_opened` entry is the creation delta of the inventory rather than an event log. It holds only a `tab_id`; the title and URL belong to the `tabs` entry with that same ID.

Downloads are tracked by a `download_id` that the caller assigns and keeps stable across every state change about that download. On `download_started`, the `url` is the address the file was finally served from, after redirects. A `download_failed` entry carries `download_id` and `url`, plus an optional `error` string with the failure or cancellation detail when it is known.